An online bootcamp offers learners a programming mentor, written in Python, for multi-week projects. The developer needs one call that condenses long chats automatically and still keeps the mentor's lengthy standing instructions cached.

On the Claude Messages API, that means threshold compaction (beta) plus a prompt caching breakpoint on the system prompt. With the Python SDK:

```python
client = anthropic.Anthropic()
messages = [{"role": "user", "content": "Review my project plan"}]
response = client.beta.messages.create(
    betas=["compact-2026-01-12"],
    model="claude-opus-5-6",
    max_tokens=16000,
    system=[
        {
            "type": "text",
            "text": "You are a helpful coding assistant...",
            "cache_control": {"type": "ephemeral"},
        }
    ],
    messages=messages,
    context_management={"edits": [{"type": "compact_20260112"}]},
)
```

The `betas` entry and the `compact_20260112` edit turn compaction on, by default at 150,000 input tokens. `system` is a list of text blocks, and `cache_control` marks the end of the prompt. The system prompt is therefore cached separately and stays valid when a summary replaces older turns.